`IZoomVideoSDKDelegate`, the session event interface of the Zoom Video SDK for Linux, has three callbacks grouped under "Recording" and one under "Live Stream" in the API reference of the partner-built Zoom plugin (anthropics/knowledge-work-plugins). The recording group is `onCloudRecordingStatus`, `onUserRecordingConsent` and the parameterless `onHostAskUnmute`. The live stream callback, `onLiveStreamStatusChanged`, receives the RTMP live streaming helper and a status.

```cpp
// Recording
virtual void onCloudRecordingStatus(RecordingStatus status,
                                   IZoomVideoSDKRecordingConsentHandler* pHandler) = 0;
virtual void onUserRecordingConsent(IZoomVideoSDKUser* pUser) = 0;
virtual void onHostAskUnmute() = 0;

// Live Stream
virtual void onLiveStreamStatusChanged(IZoomVideoSDKLiveStreamHelper* pLiveStreamHelper,
                                      ZoomVideoSDKLiveStreamStatus status) = 0;
```